**I'm new to CloudWatch. After I deploy the Claude Code Agent stack from the re:Invent 2025 demo, will anything warn me if the container is overloaded?**

Two CloudWatch alarms come by default with the CDK stack in Anthropic's archived riv2025-long-horizon-coding-agent-demo repository. High CPU is set at >90% for 2 periods, and High Memory uses the same threshold, >90% for 2 periods. Those cover utilization only. The infrastructure README suggests adding more alarms as needed and names three candidates: EFS burst credits being depleted, the service being unhealthy, and task failures. None of those three is among the defaults, so you would add them yourself in the stack code, `lib/claude-code-stack.ts`.